**Q: I assume Claude Code projects need a code repo? All I have is a support-ticket export that I keep coming back to with new questions.**

A repository isn't required. Claude Code Projects, in public beta on Pro, Max, Ultra, Team, and Enterprise plans, also suits work that isn't code, such as a folder of contracts or an export like yours. Upload the documents instead of adding a repository.

Then ask questions in the project conversation as they come up, for example "find the ten most common integration mistakes in these tickets." Threads, the sessions Claude starts for each task, deliver each write-up as a file in the project's **Context** tab.